`Authorization` is the header that carries the API key in the Claude API SDK versions for API version `2026-10-21`. Removing `X-Api-Key` from a request therefore leaves the key in place. To keep the key off a request in Python, Go, PHP or Ruby, remove `Authorization`:

```python
extra_headers={"Authorization": omit}
```

```go
client.Messages.New(ctx, params, option.WithHeaderDel("Authorization"))
```

```php
'extraHeaders' => ['Authorization' => null]
```

```ruby
extra_headers: {"authorization" => nil}
```

PHP code that stripped the key for the whole client should remove `Authorization` in a middleware.